**Proof for a skeptical product manager**

"How do we know it's working?" asks the product manager of a birdwatching app. A developer has just marked the long regional species guide for reuse across Claude requests, and the replies look the same as before, so nothing visible confirms the change.

The evidence is in the response. With prompt caching in the Claude C# SDK, where a block is marked with `CacheControl = new CacheControlEphemeral()`, each Messages call returns usage figures, and two of them are the ones to read when verifying cache hits:

```csharp
Console.WriteLine($"created: {response.Usage.CacheCreationInputTokens}");
Console.WriteLine($"read: {response.Usage.CacheReadInputTokens}");
```

`CacheCreationInputTokens` covers input tokens that went into creating a cache entry, and `CacheReadInputTokens` covers input tokens read from the cache. Logging both over a few repeated questions gives the manager real numbers.